**What `tool_search` saves**

The `tool_search` tool in the Claude Cookbook recipe "Tool search with embeddings" is a single tool that returns relevant capabilities to Claude on demand, taking the place of hundreds of definitions loaded upfront. The recipe puts the saving at 90% or more of context usage. It also credits the swap with enabling applications that scale to thousands of tools, well past the roughly 100 tools at which upfront definitions become impractical. The recipe's Python code uses `claude-sonnet-5-5`.